**Questions from developers building a browser driver on the Anthropic Python SDK**

These answers concern `browser_toolset_20260801`, the beta toolset whose member tools are carried out by a driver class that you write.

*Does the SDK shrink my screenshots?* No. It never resizes an image, and the API rejects any image beyond the model's image limits.

*What frame do click coordinates use?* They are viewport pixels, measured against a screenshot of the full viewport. Either capture the viewport (not the whole page) at device scale factor 1, or convert the coordinates in your driver.

*Will the SDK block a very long `wait`?* It will not. Only the types in a member's `input` are checked, never the values. When the `duration` of a `wait` or `hold_key` call is longer than your driver supports, raise `ToolError`.

*Where do the names come from?* Errors such as `ToolError` are in `anthropic.tools`, driver classes and results are in `anthropic.tools.browser`, and the generated inputs, blocks and `*Param` types are in `anthropic.types.beta`.

*My application uses `AsyncAnthropic`. Is the base class the same?* Use `BetaAsyncAbstractBrowserToolset20260801` in place of `BetaAbstractBrowserToolset20260801`. Its members, its `_browser_state` report and its `close` method are written as `async def`.

*Can I try a member before making any API request?* Yes. Build a `BetaToolUseBlock` by hand and give it to `tool_result()` on your driver instance, called `browser` here:

```py
from anthropic.types.beta import BetaToolUseBlock

browser.tool_result(BetaToolUseBlock(
    type="tool_use", id="toolu_1", toolset_name="browser",
    name="navigate", input={"url": "example.com"},
))
```

That call also runs your URL and file policies and your `confirm` approval callback.